**`ml_dsa_65` keys in the transparency log**

`ml_dsa_65` marks a key in the Access Transparency transparency log (beta, Compliance API) that produces ML-DSA-65 signatures, the scheme specified in FIPS 204. The signature is taken over the checkpoint's note body, the bytes before the blank line, and the context string is empty. The base64 part of the key's `verifier_key` decodes to three pieces in order:

1. the byte `0xff`
2. the text `axt.anthropic.com/ml-dsa-65`
3. the DER-encoded public key